**`source.client` values for Inference hooks. List, please, and what about unknowns?**

Five values are known in the frames that Inference hooks (Claude Enterprise only) send to your AI security server:

- `"mobile"`: an app on a phone or tablet
- `"desktop"`: a desktop app
- `"web"`: a page in a browser, a phone's browser included
- `"cli"`: a command-line tool
- `"ide"`: a code editor extension

More might be added. Handle a value you don't recognize as `null`, which means the app is unknown or none of these, and apply your default policy. In Python:

```python
KNOWN = {"mobile", "desktop", "web", "cli", "ide"}
client = frame["source"].get("client")
if client not in KNOWN:
    client = None
```

The value is advisory, because Anthropic doesn't verify what apps report.